Sharing a diligence memo outside the privilege circle can waive privilege, because a memo built from privileged or confidential virtual data room (VDR) documents takes on their status. For that reason the memo should be kept with the matter's privileged files, and decisions about who receives it should be made deliberately. A notice carrying this warning, together with a work-product header that varies by the user's role, opens every memo produced from the template in `diligence-issue-extraction`, part of the corporate-legal plugin in Anthropic's claude-for-legal repository.